"Turn the thinking all the way up," says the product owner of a flight-planning tool for drone operators, whose coding agent uses Claude Opus 5.5. The developer wants a price for that request first.

The setting in question is effort, and the step above `high` that Anthropic measured is `xhigh`. On Anthropic's SWE-bench Pro subset, in September 2026, Claude Opus 5.5 at `xhigh` scored about 1.4 points higher than at `high` and cost 2.5 times as much. That result rests on a single `xhigh` run, while `low`, `medium` and `high` averaged two runs each.

Output limits matter too. The runs capped each turn at 16,384 tokens, which cut off 2 attempts at `xhigh` and none at the three lower levels. A trial on the drone codebase should log cut-off attempts along with cost and pass rate.